An owner should see a payroll in full before approving it. Each worker appears with hours broken out by type, gross pay, and any flags about that worker's time placed alongside them. Below the individual lines sit the summed hours, summed gross, employer taxes and contributions where those are available, the cash the run requires and the date of payment. This run sheet is what Claude presents in Step 5 of payroll-prep, a skill in Anthropic's small-business plugin.